**Sandbox resources and sandbox startup in Claude Managed Agents on Amazon Bedrock**

A session in the Claude Managed Agents beta API for Amazon Bedrock has a sandbox, and resources can be attached to that sandbox. The type describing such a resource is `BetaManagedAgentsBedrockSessionResourceParams`, a union of four alternatives: `BetaManagedAgentsMemoryStoreResourceParam`, `BetaManagedAgentsS3MountResourceParams`, `BetaManagedAgentsS3ObjectResourceParams` and `BetaManagedAgentsSandboxPathResourceParams`.

The choice of resource places a condition on the agent. A resource of type `memory_store` is exempt, but every other type requires the session's agent to have the `read` tool enabled. Without it, the create-session request is rejected with a 400 error.

Resources also shape what happens when events are sent later. Events reach a session through the Send Events endpoint:

```
POST /anthropic/v1/sessions/{session_id}/events
```

If no sandbox is running when this request arrives, the request attempts to start one. The exception is a request made up entirely of `user.interrupt` events, which makes no such attempt.

Whether the request waits for that startup depends on the session. When the session has an `s3_mount` or `s3_object` resource, Send Events does not wait for the sandbox, and it succeeds even when the sandbox fails to start. Any messages the session accepted are retained in that case, so the client should not send them a second time. A session with no S3 resource and no S3 skills folder behaves differently: the request can wait for the sandbox, and it can fail if the sandbox does not start.